An espresso machine maker has a support assistant running on Claude. The descaling and cleaning procedures are already in the prompt, yet nothing tells Claude what to do with them, and the developer wants answers based on those procedures instead of general coffee advice.

Retrieval grounding, which ties Claude's responses to a fixed information set, pairs the supplied entries with an explicit direction to use them. Anthropic's IT support example opens by describing Claude as a support AI that draws on knowledge base data, lists the entries, and then states: "When helping users, always check the knowledge base first."

The developer can reuse that arrangement:

```text
You're our Support AI that draws on knowledge base data. Here are entries from your knowledge base:

<kb>
  <entry>
    <id>1</id>
    <title>Descale the machine</title>
    <content>Steps go here.</content>
  </entry>
</kb>

When helping users, always check the knowledge base first.
```